**Q: `claude plugin init` just failed on my work laptop. Did it leave half a plugin behind, and what usually causes this?**

When Claude Code can't scaffold safely, `claude plugin init` exits `1` without writing, and its message names the reason. Common causes are:

- **A bad `--with` value.** It must be one of `skills`, `agents`, `hooks`, `mcp`, `lsp`, `output-style`, or `channel`.
- **A scaffold already at the target.** Add `--force` to overwrite the existing `.claude-plugin/`.
- **Organization settings.** A managed marketplace allowlist that lacks the `skills-dir` source, or a blocklist that names it, stops the command.

In that last case, the message reads `Plugins from ~/.claude/skills/ are blocked by your organization's managed settings`. These three are the common reasons, not the only ones, so read the message first.